`identity_assertion_issuer` is an optional field of the `mcp_server_managed_auth_issuer_registered` activity in the Claude Compliance API feed (GET `/v1/compliance/activities`). It names the issuer that an MCP server's authorization server was asked to trust. When `managed_auth_mode` is "claude", this is Claude's issuer for the organization; when it is "sso", this is the issuer of the organization's identity provider. The field is always present when `outcome` is "success". With any other outcome it is present only when the request may have reached the authorization server.